**`connect`, `end`, `error` and `abort` events on `MessageStream`**

These four events describe the lifecycle of a `MessageStream`, the object returned by `anthropic.messages.stream()` in the Anthropic TypeScript SDK. `connect` is the first event and fires when the connection with the Anthropic API is established. `end` is the last event in the stream. `error` fires when an error is encountered while streaming and passes an `AnthropicError`. `abort` fires when the stream receives a signal to abort and passes an `APIUserAbortError`.

```ts
// stream is the result of anthropic.messages.stream({ … })
stream.on('connect', () => console.log('connected'));
stream.on('error', (error) => console.error(error)); // AnthropicError
stream.on('abort', (error) => console.warn(error)); // APIUserAbortError
stream.on('end', () => console.log('ended'));
```